**Contractor here, using my own account's key in a client's agent.** Every vault credential call I send to the Claude API from their `limited` cloud sandbox (Claude Managed Agents, in beta) returns 403, starting with `The organization that sent this request is not allowed from this sandbox.` Can they allowlist me?

**Answer:** Not through the host allowlist. That message marks a vault or vault credential request that failed because another organization owns the key, and a valid key can still receive it. The Claude API issues the error, so nothing added to the environment's `allowed_hosts` setting affects it. The fix is to move the vault call out of the sandbox. Asking the client to switch to `unrestricted` networking is the wrong route, because anything in the sandbox can then leave it.